Kwame handles sponsorships and sales for a personal finance newsletter on beehiiv. He needs advertising results for a meeting, a picture for the next issue and a copy of an item he already sells, and he asks whether Claude can reach any of that.

The tool list for the beehiiv connector, which is in the Claude marketplace on claude.com and links a beehiiv workspace to Claude, includes these named actions:

```
discover_publications
duplicate_product
generate_image
get_ad_report
get_asset
get_author
```

Read by name, `get_ad_report` matches the advertising results, `generate_image` the picture and `duplicate_product` the copied item. The other three point to discovering publications, retrieving an asset and retrieving an author. The connector's listing also says that Claude's access covers products and monetization data, which is where Kwame's work sits. He adds the connector with the "Add to Claude" button.